No `thinking` field, the effort parameter for thinking depth, and `tool_choice` type `auto` combined with strict tool use: this request pattern avoided a set of 400 errors on a model launched September 22, 2026. The errors were triggered by `thinking: {"type": "enabled", ...}`, by `thinking: {"type": "disabled"}`, and by `tool_choice` of type `tool` or `any`. The `tool_choice` rejection matched the behavior of Claude Fable 5.1. The model in question was Claude Opus 5.5 (`claude-opus-5-5`).